**I assumed a PHP provisioning script was the standard way to set up Claude Managed Agents. Is there a tool I'm missing?**

There is: `ant`, the Anthropic CLI. The recommended approach is to describe your agents and environments in files kept under version control and to sync those files with `ant apply`. The CLI then takes care of creating and updating them, while your PHP application only starts sessions using the stored agent ID.

In-code creation through `$client->beta->agents->create` and `$client->beta->environments->create` is for cases where provisioning has to be programmatic. If that describes your script, keep it, but in production run the create call as part of setup and never while handling a request.